**A dispatcher that returns before the job is over**

The dispatcher at a 3D-printing service is tiny: it claims a session, starts a fresh sandbox for the model-repair agent, and goes straight back for the next one. It is a Python loop over `work.poller()`, the helper that claims sessions for a self-hosted Claude Managed Agents environment (beta, header `managed-agents-2026-04-01`).

Here the loop body ends while the session's work is still running elsewhere. The poller's `auto_stop` option defaults to `True`, which posts a stop signal for the item once the loop body finishes with it. Set `auto_stop` to `False` (TypeScript: `autoStop` to `false`; Go: `AutoStop` to `param.NewOpt(false)`).

Responsibility then shifts to the sandbox. The worker inside it must post the stop when the session's work ends. Both `ant beta:worker run`, which handles one claimed session and exits, and `handle_item()` do this.